Session events sent through the Claude API from a `limited` cloud sandbox in Claude Managed Agents (beta) are rejected in stages from December 14, 2026. The error is 400 when the key belongs to the session's organization and 400 or 403 when it belongs to another organization. The rule also reaches a self-hosted worker placed inside such a sandbox, because the worker sends its tool results as session events, and those calls fail the same way.